Admin management through the Admin API opened up in most Claude Console organizations on January 7, 2027. Requests to remove an admin or to change an admin's role had failed before that date and could now succeed. This matters for scripts that sync members from another system, so their owners should check exactly what such a script sends for admins.